A library-catalog vendor calls Claude in two ways: live answers at the search box, and bulk summaries of new acquisitions. Its developer writes one resubmission routine for both, meant for periods when the cloud service storing the company's encryption key is out of reach.

Only the live path needs it. The Claude Platform workspace uses a customer-managed key (CMEK), held in the vendor's own key management service and offered through Enterprise Frontier Safeguards (beta) or Enterprise Data Controls. When that service is unreachable, requests can succeed for up to an hour and then fail.

The Messages API returns a 503 error with the code `cmek_key_unreachable`, and the caller can retry. The Message Batches API does the retrying itself, continuing until the key is available or the batch expires. For both, the fix is restoring access to the key management service.